**Q: Does `.asResponse()` in Anthropic's TypeScript SDK wait for the body to download before it resolves?**

It doesn't. `.asResponse()` returns the raw `fetch()` `Response` as soon as the headers of a successful response arrive, and it leaves the body unread. That lets you supply your own parsing or streaming logic.

```typescript
const response = await client.messages
  .create({
    max_tokens: 1024,
    messages: [{ role: "user", content: "Hello, Claude" }],
    model: "claude-opus-5-6"
  })
  .asResponse();
console.log(response.headers.get("X-My-Header"));
```

Keep in mind that for a non-streaming request the Claude API sends headers only when the response is complete. An error status makes the method throw an `APIError`. If you also want the SDK to parse the message, call `.withResponse()` instead.